Upgrading past the 4-series leaves plenty of Claude models able to send tool input to the client mid-generation. Mythos has four such entries, namely `claude-mythos-preview`, `claude-mythos-5-2`, `claude-mythos-5-1` and `claude-mythos-5`. Fable has `claude-fable-5-2`, `claude-fable-5-1` and `claude-fable-5`. Sonnet contributes `claude-sonnet-5-6`, `claude-sonnet-5-5` and `claude-sonnet-5`, Opus contributes `claude-opus-5-6`, `claude-opus-5-5` and `claude-opus-5`, and Haiku adds `claude-haiku-5-5`. All of them support the Claude API's fine-grained tool streaming, which skips server-side buffering and JSON validation.